**Why an Agent Skills client might keep the frontmatter**

Environment requirements can affect how a model carries out an Agent Skill's instructions, and a skill notes them in the `compatibility` field of the YAML frontmatter in its `SKILL.md`. Fields like this one are a reason to let the model see the frontmatter at activation time. When the model activates a skill by reading the raw file with its file-read tool, it gets the frontmatter as a matter of course. An agent with a dedicated activation tool can choose the same result. Sending everything in this way is the full-file option.